**Every version I list from my memory store has `"content": null`. Did my agent's memories get wiped?**

A null there doesn't mean that the text is gone. On the Claude API's beta List Memory Versions endpoint, the `view` parameter decides whether `content` is included, and list operations default to `basic`, which leaves it out. A request with no `view` therefore shows `content: null` throughout.

You can still see that data exists. On any version that isn't redacted or deleted, `content_sha256`, `content_size_bytes` and `path` remain populated, for instance a size of `28` and a path of `/preferences/formatting.md`.

Pass `view=full` to get the text, at up to 20 versions per page. Even then, `content` stays `null` for versions whose `operation` is `deleted` or whose `redacted_at` is set.